A craft brewery's batch-planning assistant asks Claude to condense a long chat while the brewer keeps typing. The developer's handler treats any completed response as a summary and overwrites old messages with whatever came back.

In background compaction on the Claude API (beta, header `compact-2026-09-04`), a completed response is not proof of a summary. Only `stop_reason` `"compaction"` means a compaction block was produced. Any other value means there is no summary, and the request counts as failed. The app then keeps the full history unchanged. In Python, with `sent` holding the number of messages the request contained, the replacement is guarded like this:

```python
if summary.stop_reason == "compaction":
    history[:sent] = [{"role": "assistant", "content": summary.content}]
```

A second compaction request is normally held back until the pending one is swapped in or fails. After a failure nothing is pending, so the assistant may start a new compaction request.